**Q: Do I have to hand-write raw JSON Schema to classify reviews with Claude in Python? I'd like a label, a score, some keywords and the overall tone.**

No. In the Claude Python SDK, structured outputs (responses that follow a schema you supply) accept a Pydantic model, so a short class describes the result:

```python
from pydantic import BaseModel


class Classification(BaseModel):
    category: str
    confidence: float
    tags: list[str]
    sentiment: str
```

Each of your four needs maps to one field. The label is `category`, a string. The score is `confidence`, a float. Keywords go in `tags`, a list of strings, and the tone is `sentiment`, another string. Pass `Classification` as `output_format` in a `client.messages.parse()` request to a supported model such as `claude-opus-5-6`, and the response follows those fields.